**Turning off Claude Code usage metrics on the Claude API**

With the Claude API as its provider, Claude Code reports latency, reliability and usage-pattern data unless told otherwise, since metrics are on by default there. Code, prompts and file paths are never part of that data. The opt-out is an environment variable set to 1:

```bash
DISABLE_TELEMETRY=1
```

Anyone who relies on Remote Control should know that `DISABLE_TELEMETRY` stops feature-flag evaluation too, which can leave Remote Control unavailable.